**Q: The theorem boxes in my LaTeX handouts are always plain rectangles. What should I tell Claude so they look like a real textbook's?**

Name the package. Tell Claude to use `tcolorbox` for colored theorem and example boxes instead of standard LaTeX rectangles. `tcolorbox` is a LaTeX package that gives control over colors, borders, rounded corners and spacing, which makes course materials look professionally typeset. Specifying this visual element explicitly is the recommended route to a polished, publisher-quality look when Claude converts handwritten notes into LaTeX. You might add a line such as this to your request:

```
Use the tcolorbox package for colored theorem and example boxes instead of standard LaTeX rectangles.
```